**Code review flagged my Claude upload code in Ruby for not sending a beta header. Did I miss one?**

You didn't miss one, provided your project runs version 1.64.0 or later of the Anthropic Ruby SDK. The Files API, which lets you upload a file and then reference it by ID in Claude requests, is out of beta. You call it through `client.files` on your SDK client and send no beta header at all. Your reviewer may be remembering `files-api-2025-04-14`, the header that older code used while the feature was in beta. The thing worth checking in review is the installed SDK version, because header-free `client.files` needs 1.64.0 or later.

```ruby
require "pathname"

file = client.files.upload(
  file: Anthropic::FilePart.new(Pathname("report.pdf"), content_type: "application/pdf")
)
```